# Briefing: what the agent can still do inside the OpenShell sandbox

**Subject:** the NVIDIA OpenShell demo for self-hosted Claude Managed Agents sessions in anthropics/claude-quickstarts. Each session's worker, `ant beta:worker run`, executes the agent's tool calls in a sandbox confined by `policy.yaml`. The agent runs arbitrary bash there and can read whatever the sandbox holds. The demo's README names these limits of the policy.

**Worker and agent share network access.** The policy allows six routes on `api.anthropic.com` and lists `/usr/local/bin/ant` under `binaries`. That list matches either the program opening a connection or any parent process of it. Since the worker starts the agent's shell, the shell qualifies too, and the entry does not separate the two. What restricts the agent is the route list: a request for `/v1/models`, which is not among the six, gets a 403.

**The session token should be treated as readable by the agent.** It sits in the worker's memory, and the agent's shell runs as the same user. An agent holding the token can send its own session any event the token allows, not just tool results. It can also stop its own work item, the queue entry a session gets when it has something to run.

**New programs can run.** `/workspace` and `/tmp` permit both writing and executing. The agent can create a program there and launch it, subject to the same policy.

**Some tools bypass the sandbox.** Tools that run on Anthropic's side never pass through it. The demo's agent file disables `web_fetch` and `web_search` so that the sandbox is the agent's only route to the network. Adding an MCP server opens another route.